# Granular OAuth scopes for Zoom Revenue Accelerator

The Zoom plugin is a partner-built Claude plugin for planning, building and debugging Zoom integrations, kept in Anthropic's knowledge-work-plugins repository on GitHub. Its OAuth skill includes a reference file, `granular-scopes.md`, that pairs each Zoom API endpoint with the granular OAuth scopes listed for it. A granular scope names a product, an action and a resource in the pattern `product:action:resource`, and it may end in the suffix `:admin` or `:master`. Scopes for Zoom Revenue Accelerator begin with `zra:`.

The deals endpoints show the pattern clearly. Four operations each have a plain scope and an `:admin` counterpart:

| Endpoint | Plain scope |
|---|---|
| List deals | `zra:read:list_deals` |
| Get deal information | `zra:read:deal` |
| Get deal activities | `zra:read:list_deal_activities` |
| Delete activity from the deal | `zra:delete:deal_activity` |

All four also appear in a version marked Deprecated, and those versions carry the same scopes as the current ones.

The resource part of a scope does not always match the endpoint's name. List scheduled meetings, the one endpoint in the ScheduleMeetings group, is listed with `zra:read:list_conversations` and `zra:read:list_conversations:admin`. Those are the scopes that List conversations uses as well.

The Teams group differs from deals in which suffixes it offers. Each Revenue Accelerator Teams endpoint has exactly one listed scope, and it ends in `:admin`. The reference gives no unsuffixed, user-level form and no `:master` form for any of them.